Every release, Marcus, a quality assurance lead for a grocery delivery app, types out the to-do items and the retesting tasks by hand, then logs whatever problems need sorting. He wants to know if an AI agent could enter these into Runway, where his team coordinates its releases.

The Runway (runway.team) connector for Claude has tools named for each of those jobs. For checklists there are `create_checklist_item` and `get_checklist_item`. For regression work, meaning the retesting of existing features, there are `create_regression_items` and `create_regression_step_checklist_item`. For triage, the sorting of reported problems, there is `create_triage_issue`.

Four of these five tools have names that begin with `create`, and one begins with `get`. Because the connector gives AI agents access to his Runway instance, Marcus can add it to Claude and ask an agent to create the items.